**`POST /v1/organizations/spend_limits` and pending increase requests**

`POST /v1/organizations/spend_limits` in the Claude Enterprise Admin API writes a member's limit directly, but it does not transition that member's pending spend limit increase request, which is the member's submitted ask for a higher limit. The request keeps its `pending` status after the call. To resolve it, use the approve endpoint, `POST /v1/organizations/spend_limit_increase_requests/{id}/approve`. These endpoints belong to a public beta available to organizations on Enterprise plans with usage credits enabled.